**I assumed the Common Room prospect skill makes Claude load details about my own company at the start of every request. Is that how it works?**

No. The prospect skill in the Common Room plugin calls this information "company context", meaning what the user's company sells and who it sells to (its ICP). Claude is told to load it only when a step uses it, for fit, ICP or positioning, and not for plain lookups.

When it is needed, the first place to look is `Me.company`, which gives the company's name, domains and a summary. If that is empty, the skill has Claude look the company up as an Organization in Common Room, then search the web. If neither helps, Claude is to ask the user, once per session.